The Prior Authorization Review Skill in Anthropic's Claude for Healthcare plugin includes sample case files in `assets/sample/` for demonstration purposes. Using them switches the skill into demo mode. In that mode it skips the NPI MCP lookup, which normally validates provider credentials, for the sample provider only. All other MCP calls (ICD-10 and CMS Coverage) execute normally, and the complete workflow is demonstrated with a pre-configured lung biopsy case.